A developer is building a contract-drafting app where Claude writes a whole document through a `save_draft` tool. Users click Generate and stare at an empty editor while the long text is produced, even though the request already streams.

Fine-grained tool streaming on the Claude API fits this case. It delivers a tool's input (the arguments Claude writes for a tool call) to the client while Claude generates it, skipping server-side buffering and JSON validation. Removing the buffering step shortens the time to the first fragment of a large parameter, such as a document or a block of code, which is what a latency-sensitive app needs.

The developer sets `eager_input_streaming` to `true` on the `save_draft` tool definition and keeps streaming enabled on the request. Since the server no longer validates the input first, the app accumulates the fragments and guards its JSON parse.